**Q: Looks like the Google Cloud option for `anthropic_external_key` needs just one value. Am I reading that correctly?**

Yes. In the Anthropic Terraform provider, the `anthropic_external_key` resource manages an organization's CMEK external key config, and its `provider_config.gcp` attribute has a single field, `key_name`. That field holds the full resource name of the Cloud KMS key.

```terraform
resource "anthropic_external_key" "example_external_key" {
  provider_config = {
    gcp = {
      key_name = "<full resource name of the Cloud KMS key>"
    }
  }
}
```

Check the value before applying, because a Google Cloud key's provider and `key_name` can never be changed. Azure also has a `key_name` field, but there it means the name of the key within the vault.